**Q: My system prompt tells the Claude Managed Agent to "check the vendor's current docs online." Surely that's enough for it to go look?**

Only if a tool backs that action. Each verb in the job has to map to an enabled tool or MCP server, or the config is under-resourced. Looking something up online needs `web_search` (to find pages) or `web_fetch` (to read a URL) set to `enabled: true` in the `agent_toolset_20260401` toolset. List both explicitly:

```yaml
configs: [{name: web_fetch, enabled: true}, {name: web_search, enabled: true}]
```

Under `limited` networking, add the vendor's sites to `allowed_hosts` too. Credentials are the other check: a config is also under-resourced if any MCP server lacks its vault credential or any repo mount lacks its `authorization_token`. Resolve the gaps before running.